Crashes and clean stops both need a plan when an orchestrator runs self-hosted Claude Managed Agents sessions in separate containers. If a worker dies while holding the lease on a work item, the poller can take that item back; the option for this is `reclaim_older_than_ms`, for instance `reclaim_older_than_ms=2000` in the Python SDK's `client.beta.environments.work.poller()`. For stopping, decide which side owns the call. The poller sends a stop signal once its iterator exits if `auto_stop` is enabled, so pass `auto_stop=False` when the launched container is responsible for stopping.